One-hour sandbox limit: in self-hosted Claude Managed Agents on Kubernetes and Docker Compose, this rule ends each sandbox, the environment in which an agent runs its tools and keeps its files, after about 1 hour. It applies whether or not the agent has finished, so a turn that is still running loses its sandbox partway through and continues in a new one. The limit is fixed, and no setting lengthens, shortens or removes it.